**Duplicate**, in an artifact's title menu on claude.ai, keeps a backup before Claude Code's `/design-sync` command changes a design system that moved from standalone Claude Design. That sync's changes can't be undone. When Claude shows the files to replace or remove, decline if you need their current versions or aren't sure. Open the artifact's link and select **Duplicate**, or ask the owner to duplicate it if the option is unavailable. Then run `/design-sync` again and confirm.